**Hunting for a package that is already installed**

An orchard cooperative's developer wants Claude to run longer jobs on harvest data. He spends an hour looking for a dedicated agent library, then tries autocomplete on the top level of his client and overlooks what he needs. Claude Managed Agents in Python is reached through the `anthropic` package:

```bash
pip install anthropic
```

```python
import anthropic

client = anthropic.Anthropic()
```

The resources sit one level down, under the client's `beta` namespace. `client.beta.environments` creates the environment that a run is attached to. `client.beta.agents` creates the persistent agent, which carries `model`, `system` and `tools`. `client.beta.sessions` starts runs that reference an existing agent and an environment ID.

For any class, method or field he has not seen documented for Python, he should check the Python SDK repository or the relevant docs page, and avoid guessing from cURL shapes or another language's SDK.